Who issues the server certificate decides whether the server certificate requirements of a Claude Enterprise MCP tunnel concern you. If you don't issue it, they don't apply. If you do issue it yourself, they apply, beginning with the format: supply a pair of files in PEM encoding, named `tls.crt` and `tls.key`.